A junior credit analyst hears that the Financial Services marketplace has been added to Claude. She starts a session expecting new finance tools and finds nothing different.

Adding the marketplace makes Anthropic's financial services plugins available, but each plugin still has to be added. She does this from the Plugins page in Claude:

1. Find the financial services plugins.
2. Select the financial analysis plugin, then Add. It goes first because it is the core plugin, providing shared tools and data connectors used by all the other plugins.
3. Add any further plugins that her workflow needs, such as equity research or private equity, in the same way.
4. If a plugin has connectors, which link Claude to outside data providers, connect them when asked.

After these steps, the added plugins activate automatically.